Before forming a theory about a stuck deploy or a misbehaving rollout, Claude is meant to look at what the team has already recorded about that class of incident. The lookup uses a tag: entries marked `#deploy-rollout` in `lessons.md`. This instruction sits under the "Known causes" heading of `skills/triage/references/deploy-rollout.md`, the deploy-rollout triage reference in Anthropic's On-Call Kit.